Rippit, the data platform plugin on the Claude marketplace, saves the results of its analysis as tables. Those tables persist across sessions, which means Claude can return to a saved table in a later session. Analysis therefore builds over time instead of starting over in each chat, because earlier results remain available for the next piece of work.